**Scope Selection Strategy during MCP step-up authorization**

The Scope Selection Strategy is a part of the Model Context Protocol (MCP) authorization specification, version 2026-07-28, that offers guidance on initial scope selection. Clients MAY consult it while determining required scopes in the step-up authorization flow, the process of requesting an access token with more scopes. Consulting it is optional and comes in addition to the main rule of that step, which is to take the union of previously requested scopes and the scopes in the current challenge.